**Where `spellcheck` belongs in Claude Code**

*Question:* I wanted to commit a `spellcheck` block to our repo's `.claude/settings.json`. And if our admins set `enabled` in managed settings, I figure my own `language` value merges with theirs, right?

*Answer:* Neither works that way. In Claude Code, `spellcheck`, which underlines misspelled words in the prompt input, has user or managed scope. It belongs in `~/.claude/settings.json` or in the settings your organization deploys, and the project file isn't one of those. The fields don't merge across tiers either: Claude Code takes the block from the highest tier that sets the key and applies that block in its entirety. When the managed block is the one that applies, a `language` in your user block isn't combined with it.